`experimental-claude-tag-2026-10-21` is the beta header value that switches on the Claude Tag API. Each request carries it like this:

```
anthropic-beta: experimental-claude-tag-2026-10-21
```

The Claude Tag API is a beta, and only Claude Enterprise organizations can use it. When a request omits the header, it gets `404`, whichever endpoint it calls. An organization that doesn't have the API enabled sees the same status from every endpoint, so the header is necessary but doesn't grant access by itself.